**How can I tell whether my app is the kind that Claude Managed Agents would simplify? It's a Go service.**

Look for three things in your code. It calls `client.Messages.New()` repeatedly in a loop, it runs the tool calls itself, and it appends the results to the conversation history before the next call. That Go method corresponds to `client.messages.create()` in Python and `POST /v1/messages` over HTTP.

A service that matches has a Messages API agent loop, and Claude Managed Agents (beta) replaces most of that loop code. The word is "most" because some work remains with you: your client still runs custom tools, triggered by `agent.custom_tool_use` events. History storage, built-in tool execution and the sandbox move to the session. On Amazon Bedrock, parts of the migration guidance don't apply as written.